The operations director of an intellectual property firm is preparing a budget case for the partners. They will ask how much time an AI tool for patent work really saves and what the firm would do with the hours.

For Solve Intelligence, which runs on Claude, the figures come from its customers as reported in Anthropic's case study. Efficiency gains average around 60% across patent workflows, and some customers report more than 90%. The result depends on the workflow and on how each team uses the platform, so she should present 60% as an average rather than a promise for her own firm. As for the freed hours, firms have put that capacity into three things: handling a higher volume of matters, turning work around faster, and spending more time with clients.